Every 60 seconds, and once at startup, a self-hosted Claude Managed Agents server whose inference provider is the Claude API contacts that API without running inference. It is verifying that the credential it uses for model calls is valid. These requests include none of `anthropic-managed-agents-session-id`, `anthropic-managed-agents-agent-id` or `anthropic-managed-agents-environment-id`. To use a different interval, change `health.check_interval`.